**Handling failures when listing Claude Tag Bundle Targets**

Error handling for `GET /v1/organizations/claude_tag/bundles/{bundle_id}/targets`, the Claude API's beta List Bundle Targets endpoint, has two kinds of failure to cover. One kind is the set of general HTTP errors that any method may return. The other is the endpoint's own codes, such as `organization_level_scoped_api_key_required` with status 403. A client finds a code of the second kind in the response body, nested under `error` and then `details`, at the path `error.details.error_code`.